**Troubleshooting: the score of a Claude app eval moves, but no change looks like a clear win**

*Symptom.* An eval for a Claude-powered application gives a different pass rate on each run, or several rounds of prompt changes produce differences that nobody can tell apart from chance.

*Check the case count first.* With under fifteen inputs, one flaky case is enough to swing the score. A first eval should sit at roughly fifteen to a hundred inputs, and a small set can be extended at any point.

*Then estimate the noise floor.* For a pass rate, chance variation is on the order of `1/sqrt(n·reps)`, where n counts cases and reps counts how many times each case is run. A set of 25 cases run 2 times each is inside the recommended size range, yet its floor is still around ±14 points. Being large enough for a first eval does not make a set large enough for fine comparisons.

*Compare the floor with the decision.* Write down the improvement that would actually lead to action, and set it beside the floor. If the floor is larger, the eval cannot show that improvement, however many variants are tried.

*Fix.* Raise the product of cases and reps, treating the two as a shared budget.

*Prevention.* When hill-climbing is planned, meaning repeated rounds of changing the app and rescoring it, do this arithmetic before the first round. Each round costs money, and discovering afterwards that the eval lacked the resolution is the expensive route.